**If I upload an Agent Skill with the Skills API, is it private to me until I share it?**

No. A Skill uploaded through the Skills API (`/v1/skills`) gets workspace-wide access, so it's available to all members of that workspace. Sharing works differently on Claude Models on Google Cloud (Anthropic managed). Finish security review and testing before you deploy, keeping in mind that automated Skill content scanning doesn't cover Skills API uploads. Deployment has a second part besides the upload: document the Skill in your organization's internal registry, a catalog you maintain yourselves, with its purpose, its owner and its version.